The attachment slot is all that an eval runner fills when cases for a Claude app involve artifacts in the claude-api skill's format. Artifacts include input PDFs and images, computer-use screenshots, generated HTML, SVG or plots, and files the model wrote. Display is left to the full viewer, `build-report.mjs`, which has prebuilt rendering for them but is usually absent from the extracted skill. The lite report from `build-report-lite.mjs` renders no artifacts. It links the trace file, and the user opens the paths named in each `ref` directly.